**Q: I've been doing this twenty years and want to check the logic. For a client born in 1960, `/pre-meeting` would use 75 as the RMD age unless the CRM says otherwise, correct?**

Correct. The `/pre-meeting` skill in Anthropic's Claude for Financial Advisors plugin takes the RMD (required minimum distribution) age from the CRM wherever the CRM gives one. Only when it doesn't does the skill go by birth year: 73 for members born 1951-1959, and 75 for those born in 1960 or later. A member born before 1951 is treated as having already reached it. A household member at or approaching the RMD age is listed under Planning Opportunities in the prep doc.